**What credential does a workload actually hold under WIF for the Claude API? Something permanent that I generate once?**

It is neither permanent nor generated once. With Workload Identity Federation (WIF), a workload authenticates to the Claude API using a short-lived identity token, and the issuer of that token is your own identity provider. SPIRE, the open-source reference implementation of SPIFFE, shows the pattern: it issues a signed token called a JWT-SVID on demand through its Workload API, and the workload presents that token to Anthropic's token-exchange endpoint. A successful exchange returns an `access_token` that starts with `sk-ant-oat01-`. On the Anthropic side, you register your provider as a federation issuer and write a federation rule that matches the workload's identity.